**Q: Writing team guidelines for Claude API structured outputs. What rules keep latency low?**

The theme is stability. Structured outputs enforce a response shape through a schema, and each new or changed schema pays a one-time wait while it compiles. Three rules follow:

1. Keep the schemas and the tool set stable.
2. Don't generate schemas per request. Code that assembles a different schema each time keeps paying the compile wait.
3. Don't change the format partway through a conversation. Doing so also invalidates the prompt cache, the stored prompt prefix that saves Claude from processing the same input as uncached.

Add a note for reviewers that a compiled schema stays cached only for a while after its last use.